An older integration that began getting errors on every call to a Sonnet model on February 19, 2026 may have been naming a model that was retired that day. The fix Anthropic recommended was to upgrade to Claude Sonnet 4.6, and researchers who needed continued access could ask for it through the External Researcher Access Program. The model in question was Claude Sonnet 3.7, which requests identified as `claude-3-7-sonnet-20250219`.